Nested GitLab paths such as `group/subgroup/project#123` don't get an issue link in Claude Code. When Claude mentions an issue that way in an interactive session, the reference stays plain text. Claude Code links just one shape of issue reference, the two-part `owner/repo#123` form, and a path with a group, a subgroup and a project has more than two parts.